An angel investor hears about solo founders who build phone apps with AI help and asks how far such a project can get, and how quickly. Respiro, the iOS stress management app built by Ukrainian project manager Kostiantyn Vlasenko with Claude Code, offers concrete figures.

According to Anthropic's profile of May 1, 2026, Respiro was live on the Apple App Store and had hundreds of users. It ran on an architecture involving 15+ specialized subagents, meaning AI agents that each handle a particular role, and Vlasenko built and orchestrated them himself. On timing, Vlasenko said that going from the initial idea to a full-featured, App Store-ready version took just under six weeks. The investor should read the user count as a snapshot from that date and the timeline as the founder's own account.